**Questions and answers on registering data with scvi-tools**

These answers draw on the data preparation reference in the scvi-tools skill of Anthropic's Bio-Research plugin. Registration means telling a model where the counts and metadata sit in an AnnData object, `adata`.

*Does `prepare_adata()` register the data?*
No. The function in the skill's `scripts/model_utils.py` covers mitochondrial QC, cell and gene filtering, the counts layer, highly variable gene (HVG) selection and subsetting, with batch-aware selection when `batch_key` is given. After a call such as `prepare_adata(adata, batch_key="batch", n_top_genes=2000, min_genes=200, max_mito_pct=20)`, you still run `setup_anndata` for your model.

*How are cell type labels passed?*
scANVI takes them through `labels_key`, the name of the column that holds the labels: `scvi.model.SCANVI.setup_anndata(adata, layer="counts", batch_key="batch", labels_key="cell_type")`.

*Can SCVI be told about covariates beyond batch?*
It accepts two kinds, each with its own argument. Categorical ones use `categorical_covariate_keys`, for example `["donor", "technology"]`. Continuous ones look like this:

```python
scvi.model.SCVI.setup_anndata(
    adata,
    layer="counts",
    batch_key="batch",
    continuous_covariate_keys=["percent_mito", "n_genes"]
)
```

*Is `setup_anndata` the method in every case?*
The MultiVI example for multiome RNA+ATAC data uses another one. RNA and ATAC may be held in separate AnnData objects or in MuData, and the MuData case reads an `.h5mu` file and calls `setup_mudata`:

```python
import mudata as md

mdata = md.read("multiome.h5mu")
scvi.model.MULTIVI.setup_mudata(
    mdata,
    rna_layer="counts",
    protein_layer=None,
    batch_key="batch",
    modalities={"rna": "rna", "accessibility": "atac"}
)
```